**`betaZodTool` and `betaTool()` compared: who checks the tool input?**

The tool runner in the Claude TypeScript SDK (`client.beta.messages.toolRunner`, in the beta namespace) executes a tool's `run` function when Claude asks for that tool. Two helpers define tools, and they differ in runtime validation.

| Helper | Schema language | Checked by the runner before `run`? | Developer's duty |
| --- | --- | --- | --- |
| `betaZodTool` | Zod | Yes | Write the schema |
| `betaTool()` | JSON Schema | No | Validate inside `run` |

The difference matters when streaming, because the parser that assembles streamed tool input is tolerant. It can let through an object with a missing or mistyped field. A Zod tool catches such input:

```typescript
import { betaZodTool } from "@anthropic-ai/sdk/helpers/beta/zod";
import { z } from "zod";

const getWeather = betaZodTool({
  name: "get_weather",
  description: "Get current weather for a location",
  inputSchema: z.object({ location: z.string() }),
  run: async ({ location }) => `72°F and sunny in ${location}`,
});
```

An input lacking `location` never reaches `run` here. The equivalent `betaTool()` definition gets no such check, so its `run` has to inspect the input itself.

Two failures lie outside what either schema can handle. The first is truncation: a cut-off input may still satisfy the schema. For that reason, call `finalMessage()` on each turn's stream and inspect `stop_reason`. When the turn holds a tool call and the value is neither `tool_use` nor `pause_turn`, stop. Releases of `@anthropic-ai/sdk` before 0.121.0 execute that turn's tools regardless.

The second is JSON that cannot be parsed at all. Replying with an `is_error` tool result is impossible in that case. The `tool_use` block was never completed, so no `tool_use_id` exists to address, and the turn must be re-issued.